**Say I cache a 200,000-token prompt on Claude Opus 4.8. What do I pay to store it, and what do I pay each time it gets reused?**

Prompt caching on Claude Opus 4.8 bills writes and reads at different rates, quoted per million tokens (MTok):

| Operation | Rate | 200,000 tokens |
| :--- | :--- | :--- |
| 5-minute cache write | $6.25 / MTok | $1.25 |
| 1-hour cache write | $10 / MTok | $2.00 |
| Cache read | $0.50 / MTok | $0.10 |

Sending those tokens as ordinary input at $5 / MTok would cost $1.00, so either write costs more than plain input while a read costs a tenth of it. That 10% ratio is Claude Opus 4.8's; some other Claude models price cache reads at 5% or 2.5% of base input.